The Helm fingerprint command for a Claude Enterprise MCP tunnel pulls the certificate authority (CA) certificate out of the `mcp-tunnel` secret, base64-decodes it, and prints its SHA-256 fingerprint:

```bash
kubectl -n mcp-tunnel get secret mcp-tunnel -o jsonpath='{.data.ca\.crt}' | base64 -d |
  openssl x509 -noout -fingerprint -sha256 | cut -d= -f2 | tr -d : | tr A-F a-f
```

It applies on release 3.0.0 or later, to installs that don't use your own server certificate. Argo CD and `kubectl apply` installs, including Kustomize, run it too. If the install has another name, put that name in place of `mcp-tunnel`.